`deal-screening` is a skill in the Private Equity plugin for Claude that quickly screens inbound deal flow against a fund's investment criteria. The material it screens includes CIMs (confidential information memorandums), teasers, and broker materials. It works in three steps: extracting key deal metrics, running a pass/fail framework, and outputting a one-page screening result.